**"At least one address" for a customer record**

*Hi all. I'm extracting customer records with Claude's structured outputs and the PHP SDK. Each record has a list of addresses, each address is its own object, and an empty list is useless to me. PHP's `array` type says none of that. What do I write?*

Name the element class with `itemClass` and forbid the empty list with `minItems: 1`, both in a `#[Constrained]` attribute:

```php
class Address implements StructuredOutputModel { use StructuredOutputModelTrait; public string $street; }

class Customer implements StructuredOutputModel
{
    use StructuredOutputModelTrait;

    #[Constrained(itemClass: Address::class, minItems: 1)]
    public array $addresses;
}
```

The SDK sends both arguments in the schema, so the API enforces the element shape and the non-empty requirement. The element type has to be a nested `StructuredOutputModel`, as `Address` is here. Don't raise the number to demand more entries, since `minItems` takes only 0 or 1.